Working from a conference hotel, an engineer at a water utility runs the script that labels Claude projects by treatment plant. It ran cleanly at headquarters the day before, and now it returns `403`. He suspects that his key lost a permission overnight.

The response body settles it. His script uses project tags, a beta feature of the Admin API, where many `403` errors give the cause in `error.details.error_code`. The value `ip_not_in_allowed_range` means that the request came from outside the organization's IP allowlist, the set of addresses that it permits. The fix is to send the request from an allowed address, in his case the office network where it worked. His own theory would look different: an Admin API key that lacks the scope a request needs gets a `403` error with no error code.